Kwame added a cheerful "Weather helper ready!" banner and a few debug prints to his hobby project. Since then, the app that launches it complains about unparseable output right at startup.

The project is a Model Context Protocol (MCP) server on the stdio transport, in which the client starts the server as a subprocess and reads JSON-RPC messages from its standard output. Specification version 2026-07-28 reserves that stream: the server MUST NOT write anything to `stdout` that is not a valid MCP message. A banner or a debug print breaks that rule. Kwame can move them to `stderr`, where servers MAY write UTF-8 strings for any logging purpose.

The restriction is symmetrical. If he later writes a client, it MUST NOT put anything on the server's `stdin` other than valid MCP messages, so greetings or plain-text commands are ruled out in that direction too.